**Is it true that Jira Cloud's `mypermissions` call makes you name the permissions you're asking about?**

It is. `GET /rest/api/3/mypermissions` reports your own permissions, and its `permissions` parameter, a comma-separated list, is required. It also takes `projectKey` or `issueKey`. `GET /rest/api/3/permissions` lists all permission keys.

For bulk checks, the Jira API reference in the jira-api skill of Anthropic's claude-tag-plugins repository gives `POST /rest/api/3/permissions/check`, with a body like this:

```json
{"projectPermissions":[{"permissions":["EDIT_ISSUES"],"issues":[10001]}]}
```

If the question is who belongs to a group, `GET /rest/api/3/group/member` lists the group's members, identified by either `groupname` or `groupId`.